**Q: Can `/code-review` in Claude Code follow different review instructions for different parts of a repo? I thought REVIEW.md files in subfolders were just ignored.**

They aren't ignored as of Claude Code 2.1.334, which added folder-level REVIEW.md support to `/code-review`. Local reviews now also follow REVIEW.md files found in the folders above a committed change. If a committed change sits in a subdirectory and a folder above it contains a REVIEW.md, the local review follows that file. Two conditions are part of the feature as Anthropic described it in 2.1.334: it applies to local reviews, and it concerns committed changes.